Claude's dialog box, which offers **Continue with Claude** when someone adds a connector, doesn't appear for everyone. Your connector's login page must therefore keep working. In sign-up with Claude (beta), your authorization server displays that page when the person is logged out of your product and Claude's authorization request has no `idp_hint=claude` parameter. Clicking the page's Claude button moves on to your sign-in request to `auth.claude.com`. Logging in any other way skips ahead to your permission screen, where the person allows Claude to access their account.